Hannah's event-planning app has reached the point where the language model has picked a weather lookup for an outdoor wedding in New York. She needs to know what message actually runs it and what comes back.

In Model Context Protocol (MCP) version 2026-07-28, a client invokes a server's tool with a `tools/call` request that passes the tool's `name` and its `arguments`. The required `_meta` fields, which every request MUST carry, are omitted here for brevity:

```json
{
  "jsonrpc": "2.0",
  "id": 2,
  "method": "tools/call",
  "params": {
    "name": "get_weather",
    "arguments": { "location": "New York" }
  }
}
```

A successful result looks like this:

```json
{
  "jsonrpc": "2.0",
  "id": 2,
  "result": {
    "resultType": "complete",
    "content": [
      {
        "type": "text",
        "text": "Current weather in New York:\nTemperature: 72°F\nConditions: Partly cloudy"
      }
    ],
    "isError": false
  }
}
```

Hannah's client reads the items in `content` and checks `isError`.